**Workload Identity Federation token lifetime in MCP tunnel setup**

Workload Identity Federation is how the setup component of an MCP tunnel authenticates in the programmatic-access Docker Compose install on Claude Platform (MCP tunnels are in research preview). The setup component relies on it to fetch the tunnel token, generate a CA and server certificate, and register the CA with Anthropic. Workload Identity Federation tokens are short-lived, lasting 1 hour by default, and they expire automatically. For that reason, the install has no revocation step for them after setup completes.